Jonas has been guessing. His scheduling widget frames the company calendar inside Claude, and he starts a timer to decide whether the calendar was blocked. He would prefer a direct answer about which sites are permitted.

An MCP App can get that answer from Claude. The view, which is one rendered instance of the app's UI, reads the origins that Claude allowed it to embed from the host capabilities. The read belongs in the view's JavaScript, after `app.connect()` resolves:

```js
await app.connect();
const allowed = app.getHostCapabilities()?.sandbox?.csp?.frameDomains;
```

This value is Claude's report, and it can differ from what Jonas declared in `_meta.ui.csp.frameDomains` on his server. It may be empty, it may or may not cover the calendar's origin, or it may be missing, which means Claude hasn't reported what it allowed.